**Assumptions about deploying Claude Cowork, compared with Anthropic's guidance**

Anthropic's guide "Deploying Claude across your organization" ends its chapter "Leveling up with Claude Cowork" with advice that can be set against four assumptions a rollout team might hold.

| Possible assumption | What Anthropic's guide says |
|---|---|
| Real work has to wait until later in the rollout. | Connecting the systems that let Claude Cowork get real work done is possible on day one. |
| Success means that all staff run identical plugins. | Success requires every employee to be more productive than they are today, with a clear path to the next rung of the adoption ladder. |
| Each employee starts from nothing. | Champions should get room to build, and their work should then be provisioned so everyone after them has a leg up. |
| Teams change how they work all at once. | The teams in the guide did not transform their work in a single step. |

Three terms in the table need a short gloss. Plugins are a way to customize Claude Cowork. Champions are the people given space to build with it ahead of their colleagues. The adoption ladder is the guide's picture of adoption as a series of rungs, climbed one after another.

The first and last rows both concern timing. Anthropic's position is that systems can be connected on the first day, while the larger change came gradually for the teams it describes. Of those teams' steps, the guide writes: "They each took one, then kept going."